**Subagent token figures describe only the last request**

When a subagent launched with the `Agent` tool finishes, the token numbers in its result come from one API request: the last one. They are not a sum over everything the subagent did. A Python Agent SDK application that treats them as the full run's consumption misreads them. This applies to both fields that Claude Code populates this way, `usage` and `totalTokens`.

```python
def final_request_tokens(result: dict):
    if result["status"] == "completed":
        return result["totalTokens"], result["usage"]["output_tokens"]
```